# Questions and answers: product and model filters in the Usage and Cost Analytics API

The Usage and Cost Analytics API is a beta that reports token usage and cost for Claude Console and Claude Enterprise organizations. Array filters such as `products[]` and `models[]` narrow a report, and `group_by[]` splits it into rows.

**Which request shows Claude Code cost for each user?**
Send `products[]=claude_code&group_by[]=actor` to the cost endpoint, `GET /v1/organizations/analytics/cost`. The product filter keeps Claude Code only, and grouping by `actor` divides the cost among the identities that made the requests.

**Will every row in that report be a person?**
Not necessarily. Grouping by actor can also return non-user identities and an `actor: null` row covering unattributed usage. Adding `actor_types[]=user_actor` keeps users only. That combination is also what replaces the one-row-per-user legacy Claude Enterprise reports, `user_usage_report` and `user_cost_report`.

**Is there another source for Claude Code figures?**
For Claude Console organizations, yes. The Claude Code Analytics API gives per-user activity in Claude Code along with estimated cost.

**How is Claude Tag spelled as a product?**
Rows from this API say `product: "claude_tag"`, with an underscore. The legacy Claude Enterprise reports say `product: "claude-tag"`. A `products[]` filter on the newer API works with either one.

**What happens if a model name is mistyped?**
No error is raised. An unrecognized `models[]` value just matches no data. Integrations ported from the legacy Claude Enterprise reports should note the change, because those endpoints answer the same mistake with a 400 error, and code that relied on that error to catch typos loses the signal.